An operations lead at a manufacturer keeps the company's Claude plugin marketplace in a GitLab server that the company runs itself. Recent plugin changes are not reaching colleagues, and she wonders whether the connection was removed during last week's cleanup.

The Claude Compliance API can confirm or rule that out. Its activity feed, at `GET /v1/compliance/activities`, records `gitlab_configuration_created` when an organization admin creates a self-managed GitLab configuration for syncing plugin marketplaces. It records `gitlab_configuration_deleted` when an organization admin deletes a self-managed GitLab configuration.

```http
GET /v1/compliance/activities?activity_types[]=gitlab_configuration_created&activity_types[]=gitlab_configuration_deleted
```

If no deletion appears, the next type to try is `gitlab_configuration_updated`, which covers an organization admin editing an existing self-managed configuration.